`f.filename`, on an entry `f` listed by `client.beta.files.list` for a Claude Managed Agents (beta) session, is untrusted and must not serve as a filesystem path. It can still appear in a log message. The TypeScript pattern below makes a directory for the session and names the saved copy by `f.id`; `buffer` holds the downloaded bytes.

```typescript
import fs from "fs";

const outDir = `session_files/${session.id}`;
fs.mkdirSync(outDir, { recursive: true });

const outPath = `${outDir}/${f.id}`;
fs.writeFileSync(outPath, buffer);
console.log(`Saved ${f.filename} to ${outPath}`);
```